Monday morning, a head of customer success has a team meeting in twenty minutes. She needs to know which clients are engaging with their welcome materials and how far along each one is, and she would rather not open every client's page by hand.

Her team uses Valuecase, so the Valuecase App on the Claude marketplace is relevant. It connects Claude to a Valuecase workspace, where the team's digital sales rooms and onboarding spaces are kept. According to the Valuecase App listing, Claude gets full context on the user's spaces. The listing says this lets the user review engagement, check progress, and keep customer-facing workflows moving from one place. In practice, she can put her questions about engagement and progress to Claude in a single conversation before the meeting begins.